**First Claude project here. What does a product information block look like in the Acme Insurance support chatbot sample?**

Each product gets its own triple-quoted Python constant, with the text wrapped in `<static_context>` tags: `STATIC_CAR_INSURANCE` for cars and `STATIC_ELECTRIC_CAR_INSURANCE` for electric cars. The car block holds five numbered standard coverages and three optional ones:

```python
STATIC_CAR_INSURANCE = """
<static_context>
Car Insurance Coverage:
Acme's car insurance policies typically cover:
1. Liability coverage: Pays for bodily injury and property damage you cause to others.
2. Collision coverage: Pays for damage to your car in an accident.
3. Comprehensive coverage: Pays for damage to your car from non-collision incidents.
4. Medical payments coverage: Pays for medical expenses after an accident.
5. Uninsured/underinsured motorist coverage: Protects you if you're hit by a driver with insufficient insurance.

Optional coverages include:
- Rental car reimbursement
- Roadside assistance
- New car replacement
</static_context>
"""
```

Static context means fixed background information that Claude receives in the prompt.